**How do I make check-gateway test my custom token header instead of Authorization?**

*My agent's MCP entry uses `agent_token_header`, so the signed token arrives in `Agent-Identity-Token`. Does the gateway check cover that?*

Only if you ask for it. On a self-hosted Claude Managed Agents server, `cma-server check-gateway` sends valid and invalid agent tokens (short-lived JWTs that name an agent) to an MCP gateway, and every run exercises a single header. The default is `Authorization`. Add the `-agent-token-header` flag to switch the run to `Agent-Identity-Token`:

```bash
./cma-server check-gateway -config check-gateway.yaml -agent agent_011CYm1BLqPXpQRk5khsSXrs \
  -url https://mcp-gateway.example.com/tickets -agent-token-header
```

The flag replaces the header under test and doesn't add a second one. Covering both headers takes two runs, one with the flag and one without it.